**What's the go/no-go test after a restore?**

*The team that calls our self-hosted Claude Managed Agents deployment keeps asking whether they can switch their apps back on. I just finished restoring the database backup. How do I decide?*

Run one check. With the server and sandboxes started, start a session and ask the agent to run a command.

- **The command runs:** start your clients again.
- **The command doesn't run:** keep the clients stopped and troubleshoot the deployment.

You stopped those clients before loading the backup, and they stay stopped until the test command runs. Tell the team that their restart depends on this result. The same check applies on Kubernetes and on Docker Compose.